**Which Claude Code fields does CMEK affect?**

*We use customer-managed encryption keys (CMEK). Before I build a productivity dashboard on Claude Enterprise Analytics API user activity, which code-change fields are unreliable for us?*

Three fields inside `claude_code_metrics.core_metrics`:

- `lines_of_code` (lines added and removed) can be zero.
- `commit_count` can be zero.
- `pull_request_count` can fall below the real number of pull requests.

This is deliberate. For organizations on CMEK, Anthropic leaves some details of Claude Code and Cowork use out of its usage analytics in order to protect your data. Because the values can sit at zero or under actual use, don't rely on them to measure how much your organization uses Claude Code or Cowork.